`/ip-legal:oss-review` is the open source skill in Anthropic's claude-for-legal IP Counsel Plugin. It checks the open source licenses in a repository against the user's OSS policy and flags license obligations and incompatibilities. Its role ends at flagging. The skill does not bless a commercial-use decision; engineering and legal make that decision together.